An organization on Claude Enterprise may let most groups build skills freely and share them within the group, yet want one group held to approve-first, meaning nothing its members build is shared before approval. A named reviewer and a policy can enforce that rule. If the organization also wants the product to carry part of it, skill sharing and project sharing can be switched off for just that group's members through a custom role.